**I heard Agemo was more of an AI lab before CodeWords existed, with some well-known collaborators. True?**

True. Agemo started as an applied AI lab focused on building an AI system that could generate back-end systems for workflow automation. To develop AI reasoning capabilities, the company worked with François Chollet, the inventor of Keras, and Mike Knoop, a co-founder of Zapier. Agemo later shifted its focus to CodeWords, its Claude-powered workflow automation platform for non-technical users. Anthropic's case study described that shift as bringing the lab's technical foundation into a product anyone can use.